**How to Set Up a Cache-Friendly Request on Claude Platform**

Prompt caching lets Claude reuse the processed form of a prompt's opening portion, its prefix, when a later request begins identically. These steps follow Anthropic's guidance from September 2026.

1. **Fix the tool definitions.** The Claude Messages API assembles the prompt in a fixed order and renders tool definitions at the top. Any change to them breaks the cache, so avoid definitions that reorder themselves.

2. **Defer the tools you seldom need.** Declare every tool up front, then mark the rarely used ones `defer_loading`. Deferred tools stay out of the cached prefix and are appended to the conversation only when Claude looks them up with tool search.

3. **Order content from stable to growing.** Tool definitions and the system prompt come first, and the conversation follows. Leave dynamic timestamps and IDs out of the prefix. When a system instruction has to be added later, send it as a message mid-conversation and leave the system prompt unedited.

4. **Let the breakpoint advance.** Automatic caching applies the cache breakpoint to the last cacheable block, so the breakpoint moves forward as turns accumulate.

5. **Pre-warm to reduce latency.** Send a request that has an explicit cache breakpoint and this setting:

```
max_tokens: 0
```

Claude Platform processes the prompt and writes it to the cache without generating anything. Doing this at session start, for example while a user is typing, means the first real request hits a warm cache.

6. **Watch the hit rate.** Claude Console offers prompt cache diagnostics that include the reasons for misses. If hits fall unexpectedly, the cache diagnostics API shows exactly where two requests diverged.